A sector analyst covers a young biotech with no profits, a telecom operator, and a peer group whose depreciation charges differ widely. One ratio will not serve all three. The valuation reference in the initiating-coverage skill, from the equity-research plugin of Anthropic's anthropics/financial-services repository, matches each enterprise value (EV) multiple in trading comps to a kind of business. EV/Revenue suits early-stage, high-growth or unprofitable companies, such as tech or pre-profit biotech, so it fits the first case. EV/EBITDA, where EBITDA is earnings before interest, taxes, depreciation and amortization, is the most common and suits capital-intensive industries such as manufacturing and telecom. EV/EBIT is useful when depreciation and amortization (D&A) vary significantly, which answers the third case.